**How do I shut down a work item in an environment?**

Call Stop Work, which belongs to the beta Environments API in the Claude API. It is a `POST` request to the work item's path with `/stop` on the end:

```
POST /v1/environments/{environment_id}/work/{work_id}/stop
```

Fill in `environment_id` with the ID of the environment and `work_id` with the ID of the work item you want to end. The endpoint stops that one work item, and it does so by initiating a shutdown that is either graceful or forced.